`references/auto-dialer.md` is a reference file in the rest-api skill of the Zoom plugin, a partner-built Claude plugin kept in the GitHub repository anthropics/knowledge-work-plugins. Its full path there is `partner-built/zoom-plugin/skills/rest-api/references/auto-dialer.md`. The file describes itself as the authoritative endpoint inventory for Auto Dialer, and it mirrors the official Zoom API Hub OpenAPI document for that product area. For each operation of the Zoom Auto Dialer API it gives the HTTP method, the endpoint path, a summary and the operation ID.